An operations associate at a wealth management firm gets a note from a senior advisor: find this client's accounts, show how they have performed, break the holdings out purchase by purchase, and check what fees were charged. The client also holds a private fund, and the advisor wants to know what has happened there.

Each of those requests falls within what the Black Diamond plugin for Claude covers. Its listing in the Claude marketplace says users can look up clients and accounts, pull performance and holdings down to the tax lot, track private fund activity, and review fees and transactions. With Claude connected to Black Diamond, the associate can ask for the client's accounts first, then performance and holdings at the tax lot level, then private fund activity, fees and transactions, all in plain language.